An application that gets mid-generation guidance from Claude Mythos 5.2 on the Claude API should review its model choice before moving to Claude Platform on AWS, which lists no Mythos model (5.2, 5.1, 5 or Preview) for this purpose. What AWS lists, for the Messages API and Managed Agents alike, is Claude Haiku 4.5, Haiku 5.5, Sonnet 4.6, Sonnet 5, Sonnet 5.5, Sonnet 5.6, Opus 4.6, Opus 4.7, Opus 4.8, Opus 5, Opus 5.5, Opus 5.6, Fable 5, Fable 5.1 and Fable 5.2. These are the models for the beta advisor feature there.